**Q: `cms_search_medcac` is another way to search coverage policies, right?**

Not quite. `cms_search_medcac` searches meetings of MEDCAC, the Medicare Evidence Development & Coverage Advisory Committee. It is part of the CMS Coverage MCP connector, as listed in the Healthcare MCP Tool Reference for the Prior Authorization Review Skill in Anthropic's anthropics/healthcare repository. Coverage policies have their own tools in that connector. `cms_search_ncds` searches National Coverage Determinations, `cms_search_lcds` searches Local Coverage Determinations, and `cms_search_all` searches both types together with the billing and coding articles related to Local Coverage Determinations.